**I've got years of papers saved in Google Drive. Do I really have to upload them to Claude one by one for my literature review?**

No manual uploading is needed if you connect the Google Drive integration. Once it is connected, Claude can search the collection you already keep there, identify the papers you've already read, and organize new findings alongside your current library. It pairs well with a PubMed connection: PubMed lets Claude search for papers you don't have yet, and Google Drive lets it work with the ones you do.